Searching for a permission with "credential" in its name turned up nothing for the developer of a used-bookshop inventory agent. The agent signs in to several marketplaces, and he needs one job that views the saved logins and another that maintains them.

On Claude Platform on AWS those logins are vault credentials, and they have no AWS IAM actions of their own. The vault's actions cover them. `GetVault` authorizes reading:

```text
GET /v1/vaults/{id}/credentials
GET /v1/vaults/{id}/credentials/{id}
```

Creating, updating, archiving or deleting an individual credential maps to `UpdateVault`. The viewing job therefore gets `aws-external-anthropic:GetVault` and the maintenance job gets `aws-external-anthropic:UpdateVault`. A credential's secret fields are write-only, and `GetVault` never returns them, so the viewing job cannot read the secret values back.